A rotation student inherits a folder from a departed lab member with a note: "trained model, use it for new samples." He needs to know how to open it and whether it will work for placing new cells onto it.

The first step of scArches query mapping, as the scvi-tools skill in Anthropic's bio-research plugin describes it in `scarches_mapping.md`, is loading the pre-trained reference model. scArches maps new (query) data onto such a model without retraining from scratch. One condition applies: the model must have been trained with scvi-tools.

```python
reference_model = scvi.model.SCVI.load("reference_model/")

# Or load scANVI for label transfer
reference_model = scvi.model.SCANVI.load("reference_scanvi_model/")

print(f"Model type: {type(reference_model)}")
print(f"Training data shape: {reference_model.adata.shape}")
```

He uses `SCVI.load` for plain mapping, or `SCANVI.load` if he wants to carry labels over to his cells. The two print lines show the model type and the shape of its training data.